**Afternoon eval runs score lower than morning runs**

*Asked:* Same prompt, same cases, but my Claude API eval does worse at certain hours. The logs from the bad runs show some 429s and 529s. Could the two be related?

*Answered:* Very possibly. Those are transient errors, and when a harness leaves them unretried they appear as spurious failures. That can make one time of day, or one variant under test, look worse than it is. Retry them with backoff, add jitter (a random offset on each wait), and cap the number of attempts.

Avoid the shortcut of retrying with zero delay, which is worse than having no retry at all. Such a loop multiplies cost invisibly, and it can turn a single 429 into a torn-down batch.